**I've been pointing teammates to the Usage and Cost API for Claude spend reporting. Is that still the current one?**

It's now the legacy option. For tracking an organization's usage and costs on Claude Platform, use the Usage and Cost Analytics API, which is in beta. The two names differ by a single word, so check which one you're looking at.

The paths help tell them apart. The Usage and Cost Analytics API has the endpoints `/v1/organizations/analytics/usage` and `/v1/organizations/analytics/cost`. The legacy Usage and Cost API has its usage endpoint at `/v1/organizations/usage_report/messages`. If you're in a Claude Enterprise organization, the Analytics API takes a key with the `read:analytics` scope.